**The Claude Security plugin and other ways to scan existing code**

The Claude Security plugin gives Claude Code users a deeper multi-agent scan of a whole repository, which suits code that already exists rather than changes Claude is writing. An alternative is asking Claude in a session to review a specific file or directory for vulnerabilities. `/security-review` does not fit this job, because it covers only the changes on the current branch. Both approaches read the source code in the checkout, never a running site or deployed service.